Priya, a platform engineer at a logistics company, has been asked to script the handling of the outside-service logins that her team's Claude Tag sessions rely on. She wants to know which calls exist before she designs anything.

The Claude Tag Bundle Credentials endpoints cover this work. They belong to the beta organization API. A Bundle holds credentials, and sessions that use the Bundle reach each credential's hosts and paths. All five operations sit under one path:

```
GET    /v1/organizations/claude_tag/bundles/{bundle_id}/credentials
POST   /v1/organizations/claude_tag/bundles/{bundle_id}/credentials
GET    /v1/organizations/claude_tag/bundles/{bundle_id}/credentials/{credential_id}
POST   /v1/organizations/claude_tag/bundles/{bundle_id}/credentials/{credential_id}
DELETE /v1/organizations/claude_tag/bundles/{bundle_id}/credentials/{credential_id}
```

In order, these list, create, get, update and delete. Priya notes that update uses POST, just as create does, and that the `{credential_id}` segment is what separates the two.